"Where do I even click?" asks a developer at a telecom operator whose network-outage summarizer runs on Claude Platform on AWS. She has been searching for the place to switch on Anthropic's enterprise safeguards and wants a checklist for her ticket.

Enterprise Frontier Safeguards (EFS), currently in beta, is configured in the Claude Console, and on this platform she reaches the Claude Console by opening it from the AWS Console. Her checklist has three parts, in this order:

1. Add cloud resources, meaning the storage buckets and encryption keys.
2. Turn on EFS for a workspace.
3. Check the setup.

A planning step belongs ahead of all three, because some choices can't be undone. Attaching a customer-managed key is permanent, for example, and a workspace's AWS region can't be changed after it is set.